**Our agent sends around 40 strict tools to Claude Opus 5.6 and falls back to Opus 5.5. Anything to fix before trying Claude Fable 5.2?**

Both items need changing. Claude Fable 5.2 has lower schema complexity limits for structured outputs than Claude Opus 5.6. One example is strict tools (those marked `strict: true`): the limit is 20 instead of 256. A Messages API request over a limit returns a 400 error, so your 40 strict tools would fail. Check your requests against the other schema complexity limits for Claude Fable 5.2 as well.

As for the fallback, if `claude-opus-5-5` is named as your fallback model, replace it with one of Claude Fable 5.2's permitted fallback targets.